**Image blocks in Agent SDK streaming input**

An image block attaches a picture to a message sent with streaming input, the Claude Agent SDK mode that keeps a session open for several messages. The message's `content` becomes an array with a text block and the image block, whose `source` holds base64 data. In TypeScript, for a PNG file:

```typescript
import { readFile } from "node:fs/promises";

const image = await readFile("diagram.png");
const content = [
  { type: "text", text: "Describe this image in one sentence." },
  {
    type: "image",
    source: {
      type: "base64",
      media_type: "image/png",
      data: image.toString("base64"),
    },
  },
];
```

Python builds the `data` string with `base64.b64encode(Path("diagram.png").read_bytes()).decode()`.